# Lineage of a number: where each figure on a hillclimb results page comes from

Hillclimbing with the `claude-api` skill means improving an app built on the Claude API round by round, with each variant graded against an eval set. A report builder turns the run into `report.html`. When a user wants an extra results page, every figure on it has a file as its origin, and none is typed by hand.

The builder runs before the page is made. The page's script then reads these files:

| Figure or content | Origin |
|---|---|
| Score for each case | `trajectory/scores.tsv`, written by the builder |
| Split and best variant | `_state.json` |
| Recorded results | `results.jsonl` |
| Errors | `errors.jsonl` |
| What a round changed | `vN/change.*` |

Without `node` or `bun` the builder cannot run, so the script computes per-case scores from `results.jsonl` in the same way the builder would.

Means are formed in two steps. A case may be attempted several times, and each attempt is a rep. The script averages each case over its status-ok reps and then averages those per-case values across cases. This is the builder's method, and following it keeps the page in agreement with `report.html`.

The general rules for custom pages apply as well, and two of them keep the figures interpretable. The top of the page gives the build time, one plain sentence on what is shown, and whichever of flow, cases x reps, grader and model exist so far. Each score is explained by what it measures and which way is better. A round that is still running is labelled `N/M cases`, and the same file is rebuilt in place whenever a step or round finishes.